**Are "parts" and "blocks" different things in a Claude message?**

*A teammate keeps talking about message "parts" and I've only ever said "blocks". Am I missing a feature?*

You aren't missing anything, because the two words mean the same thing. The items in the `content` list of a Claude message are blocks, and those blocks are also called "parts". In a tool-enabled conversation through the Claude Messages API, an assistant message typically has a text block, which explains in human-readable words what Claude is doing, and a ToolUse block, which tells your code which tool to call and with what parameters. Your teammate would call that a message with two parts, and you would call it a multi-block message.